SEP-2207, titled "OIDC-Flavored Refresh Token Guidance," is a Standards Track proposal for the Model Context Protocol (MCP). It was created on 2026-02-04 and has reached Final status. The proposal guides MCP implementations on how refresh tokens are issued and requested, with particular attention to Authorization Servers that support the `offline_access` scope. Because it is kept as a historical record of the design as accepted, later protocol changes are not reflected in it. The current MCP specification and its changelog hold the authoritative requirements.